**Open questions about MCP extensions in early 2025**

Who governs an extension, what an implementation is expected to do about it, and how the specification should refer to it were all unsettled questions for the Model Context Protocol (MCP). They stayed open because no process existed for proposing or adopting extensions to the protocol. That missing guidance was the stated motivation for SEP-2133, the Standards Track proposal created on 2025-01-21 under the title "Extensions", which is now Final and preserved as the record of the accepted design.